To audit her bedtime-story app, a developer compared two records of one agent run: what her live connection captured, and what she fetched afterward as history. The live capture had extra entries, and they lacked the usual finish time. She suspected the history was dropping data.

Those extras are `event_start` and `event_delta`, the live-preview events of Claude Managed Agents. They are stream-only: they arrive on `GET /v1/sessions/{id}/events/stream` and are not persisted, so the paginated list at `GET /v1/sessions/{id}/events` does not include them.

Their shape differs too. A persisted event has `id`, `type` and `processed_at`, while a preview carries only the `id` of the event it previews. Her comparison should set the previews aside and match persisted events only. The `id` on a preview tells her which event it belongs to.